**`resized_size(1075, 1520)` and Pillow (Python)**

`resized_size(1075, 1520)` returns `(924, 1307)`. The function is Anthropic's Python reference helper for the size Claude resizes an image to, and the call uses its standard-tier defaults of `max_edge=1568` and `max_tokens=1568`. The input is an A4 page scanned at 130 DPI. The helper only calculates a `(width, height)` pair. An image library such as Pillow performs the actual resize, taking the helper's result as the new size.

```python
print(resized_size(1075, 1520))  # (924, 1307)

# With a Pillow image:
image.resize(resized_size(*image.size))
```